**I had Claude build a valuation model in Excel and the numbers look great. Can I send it straight to the client tonight? It's also going into our audit file.**

Not without checking it first. Claude for Excel, Anthropic's add-in for Excel, is not recommended for final client deliverables unless a person has reviewed them, and it is not recommended for audit-critical calculations unless they have been verified. Your model falls into both categories. Using Claude for Excel to build the model is fine, since generating and populating models is one of its intended uses. The limitation concerns skipping the human step. Have someone review the workbook before it goes to the client, and verify the calculations that the audit will rely on.